**What `toolset_name` tells a computer use handler**

On a `tool_use` block, `"toolset_name": "computer"` identifies the call as an action of the Claude API computer use toolset, `computer_toolset_20260801`. Route each block on that field together with `name`. Two reasons call for the pair: a custom tool in the same request can share its name with a member (one of the toolset's actions), and a later toolset version can add members. If Claude calls a member that you withheld or never implemented, reply to that block with a `tool_result` carrying `is_error: true`.

```json
{ "type": "tool_use", "id": "toolu_...", "name": "screenshot", "toolset_name": "computer", "input": {} }
```